**Design Note: Prompts for Two Internal Claude Assistants**

We are building a competitor briefing tool and an IT help chatbot on Claude. Both prompts follow patterns from Anthropic's guidance on output consistency.

**Competitor briefings.** This prompt relies on a sample of the output. It begins by stating Claude's role as a Market Intelligence AI and the task of analyzing competitor data. The input follows in tags, as `<data>{{DATA}}</data>`. The sentence "Output following this example format:" introduces the sample, and the closing line names the companies to analyze "using this format."

The sample is nested XML. A `<competitor>` element contains `<name>`, `<overview>`, `<swot>` and `<strategy>`. SWOT stands for strengths, weaknesses, opportunities and threats, so `<swot>` holds `<strengths>`, `<weaknesses>`, `<opportunities>` and `<threats>`.

**IT help chatbot.** A chatbot needs consistent context, which is the kind of task that retrieval serves. Retrieval here means that Claude's replies are grounded in a fixed information set, and ours is the collection of help desk articles supplied in the prompt. Replies will use this format:

```text
<response>
  <kb_entry>Knowledge base entry used</kb_entry>
  <answer>Your response</answer>
</response>
```

**Verification.** To check that Claude understands how to use the articles, our trial prompt will ask it to invent its own test questions and answer them from the knowledge base in the format above. We will compare each answer with the article named in `<kb_entry>`.